The `/ship` command in Claude Code gets you a review and fixes locally on one of your own pull requests. Run it in a Claude Code session:

```
/ship
```

It is the local counterpart to Claude Ship, the set of agents (Code Review, PR Steward, and Claude Approvals) that an organization on a Team or Enterprise plan turns on for its GitHub pull requests. Turning off those agents leaves the `/ship` command on.